Cowork in Claude Desktop started getting its Ubuntu package updates over HTTPS in v19.9903.0 (2026-12-10), the release that bundled Claude Code 2.1.341. Anyone who lets Cowork reach Ubuntu's servers through a firewall has to allow HTTPS to `archive.ubuntu.com` and `security.ubuntu.com`. On Arm computers, HTTPS must also be allowed to `ports.ubuntu.com`.